**`commands/` and `agents/`: how names are formed**

`commands/` and `agents/` hold a plugin's commands and agents, and the Plugins API for Claude Enterprise requires unique names in each group: no two commands may share a name, and no two agents may either. For a command or agent inside a subfolder of one of these directories, the subfolder is part of its name. One exception exists: a file or subfolder that the manifest (`.claude-plugin/plugin.json`) names directly does not follow that subfolder rule.